**Q: If the hash check on my memory edit fails, I assume my text still gets saved and I just get a warning?**

That assumption is wrong: the update isn't applied. In Claude Managed Agents memory stores (beta), a `content_sha256` precondition makes an update conditional on the stored content hash matching the one you send. After a mismatch, re-read the memory, redo your edit on what is there now, and try again with the new hash. In Python, where `mem` is the memory and `store` is its store:

```python
fresh = client.beta.memory_stores.memories.retrieve(
    mem.id,
    memory_store_id=store.id,
)
client.beta.memory_stores.memories.update(
    memory_id=mem.id,
    memory_store_id=store.id,
    content=fresh.content + "\nWrap lines at 100 characters.",
    precondition={"type": "content_sha256", "content_sha256": fresh.content_sha256},
)
```

The retry builds on `fresh.content`, so the concurrent write is kept.